Kwame's inventory assistant, written in Ruby, treats failed lookups as if they had worked. He wrapped each call in a `rescue` and assumed that a broken lookup would throw, but nothing was raised. The Ruby client in the Model Context Protocol (MCP) "Build an MCP client" tutorial recommends a different check. An MCP tool result carries an error flag, `isError`, and a client should read it on each result instead of expecting a failing tool to raise an exception:

```ruby
content  = result.dig("result", "content")
is_error = result.dig("result", "isError")
```

The flag is then forwarded to Claude as `is_error` on the matching `tool_result` block, next to its `tool_use_id`. The spelling differs on each side: `isError` in the MCP result, `is_error` in the block sent to Claude. Tool calls should still be wrapped in `begin`...`rescue` as well.